Developers who have a prototype and want to take it to production are the audience that Anthropic and Google Cloud had in mind for a joint technical webinar series. The two companies present it under the title "Build faster with Claude on Google Cloud", and it deals with implementing Claude use cases on Google Cloud.